**Does a slow client-side tool add runtime?**

A custom tool that takes a long time on your side costs no runtime, provided nothing else is running and the session has gone idle. That is the rule for Claude Managed Agents (beta) sessions with async tools. The opposite holds when the agent is waiting on a script or on a server-run call, because the session then remains `running`. Time in that status, active or merely waiting, is what accrues as session runtime.